For two afternoons, a developer at a fishing-charter booking site has been adjusting connection pools and keep-alive settings. Her request for an agent run's history gets a status line and headers, then stalls.

Client settings are the wrong place to look. In Claude Managed Agents, the paginated call is a plain GET that returns immediately, so a hang after the headers points to one of two likely causes.

The first is a mixed-up URL. The two paths differ by one segment:

```
GET /v1/sessions/{id}/events          paginated list
GET /v1/sessions/{id}/events/stream   long-lived SSE stream
```

The streaming path is a Server-Sent Events connection kept open by heartbeats, so calling it by mistake looks like a hang. She should check the URL her code actually sends.

The second cause is a server-side stall. If the URL is right, she should report it.